**New to Anthropic's PHP SDK. What namespace do I import from to catch Claude API errors by status, and what are the class names?**

Import them from `Anthropic\Core\Exceptions`. Each common HTTP status maps to one class:

| Status | Class |
| --- | --- |
| 400 | `BadRequestException` |
| 401 | `AuthenticationException` |
| 403 | `PermissionDeniedException` |
| 404 | `NotFoundException` |
| 409 | `ConflictException` |
| 413 | `ContentTooLargeException` |
| 422 | `UnprocessableEntityException` |
| 429 | `RateLimitException` |
| 504 | `GatewayTimeoutException` |
| 529 | `OverloadedException` |
| All 5xx | `InternalServerException` |

```php
use Anthropic\Core\Exceptions\RateLimitException;
use Anthropic\Core\Exceptions\InternalServerException;
```

Because `InternalServerException` applies to any 5xx, including 500, 504 and 529, catch `GatewayTimeoutException` and `OverloadedException` before it whenever those two statuses need their own handling in your PHP code.